`kubectl describe pod` names the thing to correct in two failures of a Claude Enterprise MCP tunnel on Helm:

```bash
kubectl -n mcp-tunnel describe pod <pod>
```

Use it after a hook error if the setup Job's pod never started. Use it also in a stalled rollout when a new pod's status isn't one with a dedicated fix, and then apply the change once you have made the correction. An install with another name replaces `mcp-tunnel` with that name.